From 300+ hours to less than 10 hours is the reported change in the time needed for bulk component updates, a type of bulk content operation in enterprise marketing. The faster runs are described as having perfect accuracy. Both claims come from the customer case study that Anthropic published on Gradial, the marketing execution platform that uses Claude, titled "Gradial scales enterprise marketing execution with Claude Opus 4.7."